In a 20-turn session on Claude Sonnet 5.5 where the user steps away once or twice, for more than 5 minutes but never past about half an hour, the 1-hour prompt cache is not the cheapest route. Anthropic's tests at default effort showed 8% to 16% lower cost on that model, and 8% to 13% on Claude Opus 5.5, from refreshing the 5-minute cache with small extra calls (sent with `max_tokens: 1` in those tests). Such calls are known as keep-alive requests.